Get RBAC Group, an endpoint of the Claude API, uses the HTTP method `GET` and the following path:

```
GET /v1/organizations/rbac_groups/{rbac_group_id}
```

The placeholder `{rbac_group_id}` is replaced by the ID of the RBAC (role-based access control) Group to retrieve. The Claude API reference files this endpoint under its beta organization section. Calls to it work only for Claude Enterprise organizations, because the RBAC Groups API is available to them alone.